The `/claude-api hillclimb` command is one of two routes for testing Claude API cost levers once a project has an eval. Given the goal "Cut cost per request", it conducts a search of its own. The other route stays inside `/claude-api cost-optimize` and measures that workflow's ranked shortlist against the eval, making one change at a time and keeping or reverting it.